Two engineers at a young scheduling-software company realize they have spent a month building plumbing so their agents can recall each customer's habits, while the product itself has stalled. They wonder whether another startup has handed that work off.

Ando has. The company is building its workplace messaging platform on Claude Managed Agents and uses the built-in memory to capture how each organization interacts, instead of building memory infrastructure itself. Ando described its situation this way: "A lot of our work at Ando is making sense of fast-moving, messy conversations between teams and their agents. Memory lets us stop building memory infra and focus on the product itself." The memory layer is part of Managed Agents, stores memories as files, and was released by Anthropic in public beta on the Claude Platform.